**What label should a dropdown use for a Claude Managed Agents integration?**

*Our tool has a dropdown where users pick what handles their task. One option runs on Claude Managed Agents. What do I call that option?*

Use "Claude Agent". Anthropic's branding guidelines for partners integrating Claude Managed Agents (a beta feature) list it as an allowed name and as the preferred one for dropdown menus. The shorter "Claude" is allowed when the menu itself is already labeled "Agents", so the full "Claude Agent" is the choice for a dropdown without that label. Don't lengthen it to "Claude Code Agent" or "Claude Cowork Agent", since neither is permitted. Referencing Claude at all is optional, but if the dropdown entry does name it, "Claude Agent" is the preferred wording.